A graduate student in a software security course has spotted a possible weakness in an AI assistant that reviews pull requests on GitHub. She has never reported a flaw to a company before and wants to know how the maintainer regards outside researchers.

The assistant is Claude Code Action, which Anthropic maintains in the repository anthropics/claude-code-action. Anthropic states its position in that repository's security policy, SECURITY.md: "The security of our systems and user data is Anthropic’s top priority. We appreciate the work of security researchers acting in good faith in identifying and reporting potential vulnerabilities." The appreciation is expressed for researchers who act in good faith. If she goes on to validate the vulnerability, the policy asks her to report it through the submission form on HackerOne, where Anthropic's security program is managed.